Numbers are centered and text is left-aligned in the tables of the Pitch Agent's pitch-deck skill, through `<a:pPr algn="ctr"/>` and `<a:pPr algn="l"/>` respectively. A numeric cell looks like this in PowerPoint's OOXML markup:

```xml
<a:tc>
  <a:txBody>
    <a:bodyPr/>
    <a:lstStyle/>
    <a:p>
      <a:pPr algn="ctr"/>
      <a:r>
        <a:rPr lang="en-US" sz="1000"/>
        <a:t>22.1</a:t>
      </a:r>
    </a:p>
  </a:txBody>
  <a:tcPr/>
</a:tc>
```

The `<a:tc>` cell pairs a text body of paragraphs and runs with an `<a:tcPr>`. Cells sit inside the row element, written `<a:tr h="370840">` in the PowerPoint XML Reference of anthropics/financial-services, where `h` is the height in the length unit EMUs.